**Questions and answers on `items.sources` in the Claude Tag Slack channels data source**

These answers concern `anthropic_beta_claude_tag_slack_channels`, a data source in the Anthropic Terraform provider, which is in public beta. It lists a Slack workspace's channels as `items`, and each item's read-only `sources` block names the settings level behind each value in `settings`.

*Why is `items.sources.instructions` a list?*
Instructions for Claude add up: the text of every settings level that sets them is joined. One level is therefore not always enough to describe their origin, and this member is an Attributes List, unlike the other members of `sources`.

*What order does that list follow, and can it be empty?*
It runs broadest first, matching the order in which the text is joined, and it includes every level that contributes text. It is empty when none does.

*What does the `slack_channel` level carry?*
Under both `items.sources.enabled` and `items.sources.environment_id`, `slack_channel` has the string attribute `slack_channel_id`. That value is the channel's identifier and begins with `slch_`. It is not Slack's identifier for the channel, which begins with `C` or `G`.

*What is inside `items.sources.enabled.slack_grid_channel`?*
It holds a `slack` block with Slack's own identifiers for the channel under another workspace. In that block, `channel_id` begins with `C` or `G`, as in `C0456EFGH`, and `workspace_id` begins with `T`, as in `T0123ABCD`.

*Can these attributes be set in a configuration?*
They cannot, because they are read-only. The data source's arguments are the required `slack_workspace_id` and the optional `betas`, `include_inherited`, `max_items` and `slack_channel_id`.